**Q: My understanding is that Anthropic's clinical trial protocol skill waits for my go-ahead before it runs anything. Is that right?**

Yes. The orchestrator of the clinical-trial-protocol-skill in anthropics/healthcare, meaning the top-level instructions that coordinate its steps, follows what it calls a "SIMPLE START" approach. It tells Claude to display the welcome message first. Next, Claude is to ask you to confirm that you're ready to proceed, with a yes or no, and to wait for that confirmation. After that, the instructions send Claude directly into the Full Workflow Logic, where the subskills (the individual step files) run automatically and in sequence.